**Autocompaction in the computer-use-best-practices quickstart: what actually happens?**

Setting `cfg.enable_autocompaction` in this claude-quickstarts demo turns on the API's server-side context-management edit, a form of summarization. Nothing happens until total input tokens cross `cfg.autocompaction_trigger_tokens`. At that point the server makes a separate sub-call that condenses the conversation so far into a short summary block. On the next turn, the client discards everything that came before that block.

The work is thus split: the server writes the summary and the client drops the old history. The README lists the feature as on by default, applied only on supported models (Sonnet/Opus), and as a first-party-only beta, so enabling it with Vertex or Bedrock raises a `ValueError` at startup.